**Does a home-built package need its own routing code?**

A developer at a catering company uses Anthropic's ready-made Excel capability to have Claude build ingredient spreadsheets. She has now written her own package of portion-sizing rules, and she has started on a keyword router that would decide when to feed those rules to Claude.

The router is unnecessary. Both packages are Agent Skills: the Excel one is a pre-built Agent Skill from Anthropic, and hers is a custom Skill. The two kinds work the same way. Once a Skill is available in the environment, Claude uses it automatically when it is relevant to the request.

Her work is to make the Skill available and to describe it well. In the Messages API, she lists each Skill's `type` and `skill_id` in `container.skills` and includes the code execution tool. Claude matches requests against the Skill's `description`, which should say what it does and when to use it.